**Q: My call to re-enable a Claude API key failed. The HTTP status alone doesn't tell me much. Where's the specific reason?**

Read `error.details.error_code` in the response body. The Enable API Key endpoint (`POST /v1/organizations/api_keys/{api_key_id}/enable`, beta organization API) reports its specific error codes in that field. It matters because two codes share each status: `org_api_key_limit_exceeded` and `workspace_api_key_limit_exceeded` both come with HTTP 400, while `api_key_requester_unconfirmed` and `sandbox_egress_restricted` both come with HTTP 403.

Those four codes are not the only possible failures. Like any method of the Claude API, this endpoint can also return the general HTTP errors, so your error handling needs a fallback path for failures that don't match one of the endpoint's own codes.